**Messages that signal preview scripts were turned off**

A Browser pane preview in Claude Desktop that closes with text starting `This preview closed because scripts are turned off for previews.` was running scripts when Desktop picked up an organization setting ahead of a restart. Related symptoms in SSH and WSL sessions are blank script-drawn charts and tables in the Browser pane, and HTML displayed as code in the file pane alongside `HTML preview isn’t available here, so this file is shown as code.` The managed setting behind all three is `disableRemotePreviewScripts`; administrators have users restart Desktop to make sure it takes hold.